Protection with trusted devices applies to claude.ai projects in the new projects experience. A protected project can be used only on a device that the person registered as trusted. Its project tags, a beta feature, aren't removed by the protection: the project keeps them. An integration can't list protected projects or check a project's protection status, because no API shows which projects are protected.